When a user wants a report, memo, letter or template delivered as a Word file, or needs to swap an image, run find-and-replace, or handle tracked changes and comments in a .docx or .dotx, Anthropic has a skill meant for the job. It also applies to professional formatting like letterheads, page numbers, headings and a table of contents. Requests involving PDFs, spreadsheets, Google Docs or coding unrelated to generating documents fall outside it. That skill is named `docx`, and it lives at `skills/docx/SKILL.md` in the anthropics/skills repository on GitHub.